A support engineer at a home-brewing supply shop files a ticket: "Please add me to the recipe-scaler project as a developer." The admin opens the Claude Console and looks for a way to put the engineer on a member list. The shop uses Claude Models on Google Cloud (Anthropic managed).

That step is not part of this platform. On Claude Models on Google Cloud (Anthropic managed), and equally on Claude Platform on AWS, the cloud provider's identity and access management (IAM) determines who can call the API in a workspace. Workspace members and workspace roles such as Workspace Developer are not assigned, not even in the Claude Console.

The admin resolves the ticket in Google Cloud by granting an IAM role on the project, which then applies to every workspace in that project. On AWS, the equivalent is an IAM policy naming the workspace's Amazon Resource Name (ARN).